The admin portal is where a Claude for Government administrator uploads a skill to distribute it to the members they manage. A skill is a set of instructions that Claude loads when a task matches it, and it can be uploaded on its own or inside a plugin. In both cases, members receive it in a plugin in Claude Desktop. To change the skill the administrator updates the plugin, and to retire the skill the administrator removes the plugin.